`SandboxNetworkConfig`, the sandbox network type in the Python Agent SDK, is declared as a `TypedDict` with `total=False`. That declaration makes each of its nine keys optional, so a valid value can contain any subset of them. The keys cover domains, Unix sockets, local port binding, Mach service lookup and proxy ports.

```python
class SandboxNetworkConfig(TypedDict, total=False):
    allowedDomains: list[str]
    deniedDomains: list[str]
    allowManagedDomainsOnly: bool
    allowUnixSockets: list[str]
    allowAllUnixSockets: bool
    allowLocalBinding: bool
    allowMachLookup: list[str]
    httpProxyPort: int
    socksProxyPort: int
```